# Decision guide: does the Pyvar Arch API Gateway plugin fit your work?

The Claude plugin marketplace on claude.com lists a plugin called Pyvar Arch API Gateway. Four questions help you decide whether to use the listing's "Add to Claude" link.

**Which codebase do you work on?** The plugin's single skill, `pyvar-arch-api-gateway`, is addressed to people who contribute to pyvar, the codebase at github.com/fibtecltd/pyvar. If you contribute there, you are the reader that its architecture notes name.

**What do you need explained?** The skill describes how the pyvar API gateway is constructed. A contributor who wants to know how that gateway arranges its FastAPI routers, what conventions its routes follow, or how its Pydantic v2 request models are set up is asking about subjects that the notes include.

**Is your topic in the summary?** The listing sums up its architectural coverage as FastAPI, Pydantic v2, JWT and API-key auth, orjson, rate limiting and OpenAPI. A question about authentication or rate limiting in the pyvar gateway matches that list.

**What is known about the developer?** Pyvar Arch API Gateway carries the Verified developer tier. The marketplace applies that tier to plugins from developers whose identity has been verified by Anthropic.

The plugin's marketplace categories are Engineering, APIs and Code.